An IT administrator supports a team whose traffic crosses a gateway that releases each answer only when it is complete. Long Claude Code tasks keep ending in `API Error: No response from API`.

The error means no response headers arrived in time, on the first attempt or the retry. Raising `API_TIMEOUT_MS`, the request timeout, makes the retry wait longer. On Amazon Bedrock, where the retry shares the first attempt's deadline, the administrator must also raise `CLAUDE_STREAM_FIRST_BYTE_TIMEOUT_MS`, which sets the first attempt's wait:

```bash
export API_TIMEOUT_MS=1200000
export CLAUDE_STREAM_FIRST_BYTE_TIMEOUT_MS=900000   # also needed on Amazon Bedrock
```

A milder pattern has its own fix. If the first attempt keeps timing out and the retry then succeeds, raising `CLAUDE_STREAM_FIRST_BYTE_TIMEOUT_MS` lets the first attempt wait long enough too. That variable is clamped to between 10 seconds and 30 minutes.